The `/pre-meeting` skill in Claude for Financial Advisors, a plugin from Anthropic, tells Claude to report its writes in the close of its reply. A write here means anything created or renamed in a connected system, most often a portfolio saved to the analytics platform. Each one is named in plain English at the end. The statement is a report of what happened and is not to be phrased as a second request for approval.